A marketing lead at an architecture practice has style documents and proposals but no recorded calls or meeting notes. He asks whether parts of the voice guidelines should change because of that.

They should, according to the guideline template in Tribe AI's Brand Voice plugin for Claude Cowork. Its usage notes give two rules. If transcript data is unavailable, the "Language That Works" and "Language to Avoid" sections are omitted. The first of these ranks phrases by effectiveness from conversation analysis, and the second lists anti-patterns.

The other rule says that if only documents are available, with no transcripts, this is to be noted in the metadata. The template's "Generation Metadata" block sits at the top of the guidelines and includes these lines:

```markdown
- Documents processed: [N]
- Conversations analyzed: [N]
```